An application that shows thinking text to its users will find that text missing after moving from Claude Haiku 4.5 to Claude Haiku 5.5, because the newer model leaves it out unless asked. What a request can opt in to is a summarized form of the thinking. To get it from Claude Haiku 5.5, set the value `"summarized"` on the `thinking.display` field of the Claude API request.